An Excel model's assumptions need a stated rationale, which goes in comments on the blue text cells. Where the data came from is recorded either in cell comments or in a notes area inside the tabs, complex calculations get explanatory comments, and the methodology gets a description. These expectations make up the Documentation quality standard in Task 2 (Financial Modeling) of the initiating-coverage skill, published by Anthropic in the anthropics/financial-services repository.